`kubectl -n mcp-tunnel get secrets` settles whether an `AlreadyExists` error matters when a Claude Enterprise MCP tunnel install reuses the namespace of a removed one. If the output shows no Secret left over from that earlier install, the error is harmless. A leftover is a problem, because setup keeps a certificate authority (CA) that it finds in the namespace. In that case, switch to another install name, store the connect token again, and delete the `tunnel-connect` Secret if you just created it in the old namespace.